Choosing a cloud for a ski resort's operations agent came down to four wishes: a backup when a request can't be served by the first model, quicker replies, a way to investigate prompt cache misses, and an allowance that bounds each long job. On Claude Platform these correspond to server-side `fallbacks`, fast mode, cache diagnostics and task budgets.

Amazon Bedrock supports none of the four. Google Cloud Vertex AI covers two. Fast mode runs there on Claude Fable 5.2 and Claude Mythos 5.2, plus Claude Opus 5.6 if the Fast Mode docs page lists it for Vertex AI. Task budgets are in beta with header `task-budgets-2026-03-13`. Server-side `fallbacks` and cache diagnostics are missing on Vertex AI too.

The first-party Claude API offers all four, with `fallbacks` and task budgets in beta, so the resort builds there if every wish is firm.